Survey data at a research institute sits on an old, throttled file server. A staff programmer there lets scientists ask Claude for datasets, and many fetches die partway.

The institute's MCP server, added as a connector from Claude's Connectors Directory, returns files with File Uploads and Downloads (`io.modelcontextprotocol/files`), an experimental extension. Anthropic's servers fetch each file with `GET` requests, and the storage has to meet these limits:

| Step | Limit |
| - | - |
| Start responding to a `GET` | 30 seconds |
| Send the response body | 30 seconds plus 1 second for each 256 KiB, with at least 1.875 MiB in any 30 seconds |
| Total time of one `GET` | 290 seconds |

Exceeding any of them fails the download. A 20 MiB body, for example, has 110 seconds. The programmer lists a file only after it's ready to fetch and moves datasets to storage that holds the minimum rate.